**Q: I wrote my own eval last year and it runs fine. If it passes the handful of pre-round checks in `/claude-api hillclimb`, does that mean it's fully vetted?**

No. The checks that must pass before round 1 of hill-climbing are only a subset of the full eval audit checklist. The `/claude-api hillclimb` flow, which improves a Claude-powered app by repeated runs against a fixed eval, calls for the whole audit in its first step.

The audit covers three parts of the eval: the cases, the runner that executes them, and the grader that scores them. An eval that was not built through `/claude-api build-eval` has not had these checks, and that includes your hand-written one. Audit all three parts before you begin climbing.